The IT lead at a salmon farming company retired in spring, and the identity provider deprovisioned his account that week. Months later a developer notices that the crew onboarding job still authenticates to the Claude Enterprise organization with the credential he set up. She had assumed that it would die with his account or time out.

Neither happens. Admin API keys belong to the organization rather than to an individual, and a key created in claude.ai does not expire. Removing the creator, or deprovisioning him through the identity provider, ends his own access and leaves his keys working. A role downgrade would not have touched them either: each key stays active with the scopes it was created with.

The secret also still works for anyone holding a copy, so the fix is to create a replacement key, switch the job to it and delete the old one.